One designer is joining Amara's product team and another is moving to a different unit. Amara handles onboarding automation, and she needs to see who is in the team's Claude Enterprise group, put the newcomer in, and take the other person out.

The Claude Platform Organization API manages the members of an RBAC Group with three operations. Listing and adding share a path, and removal appends the user's ID:

```
GET /v1/organizations/rbac_groups/{rbac_group_id}/members
POST /v1/organizations/rbac_groups/{rbac_group_id}/members
DELETE /v1/organizations/rbac_groups/{rbac_group_id}/members/{user_id}
```

`GET` lists the members, `POST` adds a User, and `DELETE` removes a User. Amara has to consider the group's origin first: membership of groups provisioned by an identity provider (source type `"scim"`) cannot be modified via the API. That limit covers both adding and removing.